# Release-day runbook: shipping a new model to a Claude Managed Agents agent

This runbook is for Claude Managed Agents (beta, header `managed-agents-2026-04-01`). On Amazon Bedrock, parts of the process differ, so read the Claude Managed Agents for Amazon Bedrock guide first.

**Step 1. Find out who owns the agent definition.** If the agent is managed with `ant apply`, edit the agent's file. Changing the agent by any other route makes the next `ant apply` refuse to run. If the Terraform provider manages it, edit the agent's resource, because otherwise the next `terraform apply` changes the model back.

**Step 2. Assemble a single change.** Write `model` as an object containing the new model's ID and every setting you decided on, such as `effort`, `speed` or `inference_geo`. Revised prompts belong in this same update, and so does any change to the advisor, the second model that an agent can consult.

**Step 3. Apply it and record the version.** The update produces a new agent version.

**Step 4. Move whatever still points at the old version.** Three kinds of reference stay behind:

- version pins used when creating sessions
- scheduled deployments
- other agents that list this agent

**Step 5. Repeat step 4 for every agent you touched.** Updating a listing agent gives that agent a new version too, so its own pins, deployments and listing agents now need moving.

**Step 6. Check the schedules last.** A scheduled deployment left on the old version keeps using the old model. Once that model is retired, the next scheduled run fails and the deployment stops starting sessions. Moving the deployment to the new agent version prevents this.